To avoid signing in repeatedly, a build engineer once generated a long-lived token with `claude setup-token` and exported it on his workstation. Now he wants to follow a Claude Code session from his tablet, and he gets "Remote Control requires a full-scope login token".

The token is the cause. Long-lived tokens from `claude setup-token` or the `CLAUDE_CODE_OAUTH_TOKEN` environment variable can't establish sessions for Remote Control, the feature that connects claude.ai/code and the Claude mobile app to Claude Code on your machine. He fixes it in three steps:

1. Remove `CLAUDE_CODE_OAUTH_TOKEN` from the shell environment or from the `env` block of the settings file.
2. Run `claude auth login`.
3. Restart Claude Code.

If he doesn't find the variable in his shell setup, the settings file's `env` block is the other place to look.